**Mid-session re-authorization in the MCP Inspector**

Re-authorization is the MCP Inspector's response when a token expires or is revoked partway through a session. The Inspector parses the server's `WWW-Authenticate` challenge, re-runs the OAuth flow, and then the failed request is retried: the CLI retries it automatically, while the web client asks you to retry the action. A challenge that uses the `DPoP` scheme is read the same way as a `Bearer` one. Whether the server refused the single request with a `401` or with a `403 insufficient_scope`, the Inspector handles it without dropping the connection.